The Catalyst by Zoho plugin lists four tools on its Claude marketplace page:

```
ZohoMCP_executeTool
ZohoMCP_getFeatures
ZohoMCP_getSchema
ZohoMCP_listTools
```

Each name starts with the prefix `ZohoMCP_`, followed by an action written in camel case. These are the tools shown for a plugin whose stated purpose is helping developers use Catalyst services directly from their coding workflow.